**A teammate mentioned "Environment Work" while we were discussing Claude Managed Agents. Is that a product, a setting, something else?**

It's an SDK resource, and it applies to self-hosted environments. In Python and TypeScript you reach it through environments, at `client.beta.environments.work`, where it offers three client methods:

- `client.beta.environments.work.poller`
- `client.beta.environments.work.stats`
- `client.beta.environments.work.stop`

Alongside them is `client.beta.environments.work.worker(...)`, a factory that returns the self-hosted worker class, `EnvironmentWorker`. Keep all of this apart from the methods on `client.beta.environments` itself (`create`, `retrieve`, `update`, `list`, `delete`, `archive`), which manage the environment object. Like the rest of Managed Agents, Environment Work is in beta.